After a pilot of a sales-forecast chatbot, a developer at a sportswear brand changes the workspace's retention settings and writes "pilot data cleared" in the wrap-up notes. Her organization got access to Enterprise Frontier Safeguards (EFS, in beta) on Claude Models on Google Cloud (Anthropic managed) before the pilot began.

The note is wrong. With EFS access, workspaces configured to retain data, whether in Anthropic-managed storage or the company's own bucket, may keep copies of API requests and responses. Reconfiguring workspace or organization settings later doesn't remove copies that were already kept.

Whether her team can see those copies is a separate matter. The team can read a copy only if it connects **Safety Case and Transcript storage** or if Anthropic flags that copy for the team's review. She corrects the note to say that pilot copies may remain.